"Client toolset" describes how Claude's browser use tool is built: Anthropic defines the set of tools, and the developer's application carries out the calls. With it, Claude can navigate to webpages, read them, and interact with them. The browser is the application's own, and each call that Claude makes runs through the application's browser automation. Anthropic's side runs none of it. The toolset's type in a Messages API request is `browser_toolset_20260801`.